**A modified file survives syncs in a read-only store**

An agent runs a `bash` command that rewrites a memory file, and several syncs later the file still has the rewritten content. This is expected for a store attached with `access: "read_only"` in a Claude Managed Agents self-hosted sandbox (beta). Syncing alone does not restore the file. The altered copy goes away only when the store receives a new version of that memory, which your worker writes over the file at its next sync, or when the worker is done with the session and deletes the directory.